**Questions about the map and its appearance in `claude-security --tui`**

*What does the map in the Claude Security plugin's full-screen view represent?*
It shows the scanned code as dots grouped in tiles, one tile per file, with size following the file's length. A very large repository gets one tile per folder.

*How can I tell what the agents are doing?*
Orange dots are lines that an agent reads now, and blue dots are files that an agent searches now. Strong dots have been read, and faint dots have been read by no agent. The symbol `✻` is an agent. A `◆` is a lead, a place in the code reported by a researcher agent, and a ring or a label with an ID is a candidate, a possible flaw that verifier agents vote on.

*How large must the window be?*
The view needs 30 columns and 8 rows at minimum. The map and panels sit side by side from 94 columns upward. If no map shows, press `m`.

*Why is the view dark in my light terminal?*
Dark is the default. Without `--light` or `--dark`, the view turns light only when `COLORFGBG` names a light background, so add `--light`.

*Why did `--light` change nothing?*
Both theme flags are inert with 16 colors or no color, where the terminal's own colors apply. `NO_COLOR=1` selects no color, and `FORCE_COLOR=1`, `2` or `3` selects 16 colors, 256 colors or full color.

*What else can be adjusted?*
`--nerd-fonts` shows icons and requires a Nerd Font in the terminal, `LC_ALL=C` keeps to ASCII characters, and `CLAUDE_SECURITY_REDUCED_MOTION=1` reduces motion.